**Two notices for incomplete TRES transaction data**

"USD value unavailable for some assets." is the notice displayed when fiat values are absent, and in that case the amounts are still listed, just without USD. A second notice, "No asset movements recorded — the tx may be a failed or contract-only interaction.", accompanies a header-only display for a transaction whose list of child sub-transactions (its individual token movements) is empty. Both messages come from the error handling of tres-tx-story, a skill in the TRES Finance plugin for Claude Code.